**Am I right that AWS availability mattered when the bank N26 picked Claude, and that it wasn't only about what the model could do?**

Yes, both counted. According to Anthropic's customer story, N26 selected Claude for its advanced reasoning and its multimodal capabilities, which the story says proved essential for the sophisticated decision-making in financial processes. The delivery route mattered too: Claude was available through AWS Bedrock in Europe, and that provided the regulatory compliance, security and scalability that N26 required as a fully licensed bank.